**Success and failure tags for a museum ticket kiosk**

The kiosk assistant at a science museum checks time slots and prints tickets, and both actions finish in a moment. Its developer wants each tool reply tagged clearly as worked or broke. He assumes the tag comes bundled with the machinery for long jobs.

It doesn't. On the Claude API, the first result of any tool that the application runs can carry `status: "completed"` or `status: "failed"`, and such a call doesn't need the wait tool, the `wait_20261101` entry that lets Claude wait for slow results.

```json
{
  "type": "tool_result",
  "tool_use_id": "toolu_01",
  "content": "The printer is out of paper.",
  "status": "failed"
}
```

The wait tool becomes required once `messages` contain a running result or a late result. A `failed` result needs non-empty text, and the block can't also have `is_error`.